**A cache write at a position you never marked**

An application that uses Claude API prompt caching may see written tokens that match none of its own breakpoints. Before hunting for a bug, check `usage.cache_creation`: if the extra tokens fall under `ephemeral_5m_input_tokens` and the request involved web search, they may be entirely normal. On requests that have caching in use, the API adds a 5-minute write following the tool results without being asked. These automatic writes come from server tools, of which web search is one, and they invalidate nothing.